Integrations, APIs and authentication configurations each have named tools in a Claude marketplace plugin. For integrations, the names are `list_integrations`, `list_integration_endpoints` and `list_integration_instances`. For APIs, they are `list_apis` and `get_api`, and for authentication configurations, `list_auth_configs` and `get_auth_config`. A further tool is called `list_tools`. All eight appear on the listing for Lorikeet, the plugin on claude.com.